**Reading a transcript by its IDs: async tools on the Claude Messages API**

A conversation that uses async tools, where a slow custom tool call stays open while Claude continues, is easiest to follow through its call IDs. This example ran on `"model": "claude-opus-5-6"` with `"max_tokens": 16000`. The feature is available on Claude Opus 4.8 and newer models.

| # | Role | Content | ID |
| --- | --- | --- | --- |
| 1 | `user` | The task: run the `api` package's tests | none |
| 2 | `assistant` | `tool_use` of `run_tests` | `toolu_01` |
| 3 | `user` | `tool_result` with `status: "running"` | `toolu_01` |
| 4 | `assistant` | Text plus `tool_use` of `wait` | `toolu_02` |
| 5 | `user` | Two `tool_result` blocks | `toolu_02`, `toolu_01` |

**The thread of `toolu_02`.** This ID is born in message 4. Having received the running result, `claude-opus-5-6` wrote "The tests are running." and, in the same message, called the wait tool with `"name": "wait"` and an empty `"input": {}`. That call is how Claude signals that it has nothing else to do or say until a result arrives. The application holds it unanswered while the tests run, and no request is open during that time. It then answers with a brief text under the same ID:

```json
{ "type": "tool_result", "tool_use_id": "toolu_02", "content": "A result arrived." }
```

**The thread of `toolu_01`.** This ID spans messages 2 to 5. The real outcome travels in a block of its own, separate from the answer to `wait`:

```json
{ "type": "tool_result", "tool_use_id": "toolu_01", "content": "227 passed, 1 failed: test_login" }
```

A `wait` call in message 4 is one of three possible responses. Claude can instead call other tools or end its turn with text for the user.